A developer advocate rehearsing a demo of the assistant-ui × Claude Managed Agents quickstart expects replies to appear word by word, but each one lands in a single piece. He is about to rewrite the streaming code.

The likely explanation is access rather than a defect. Token previews come from `event_deltas` streaming, which is part of the 2026-07-01 Claude Managed Agents update and rolls out per organization. When an organization has not been given access, the parameter is silently ignored: no `event_start` event arrives, and replies come through whole.

The quickstart's setup guide says this is not a bug, and the same code path handles both behaviors. Its advice is to confirm which behavior the organization has before "fixing" streaming. Whether `event_start` events arrive on the stream is the sign to check.